**Checking for vulnerabilities, blocking malware, segmenting networks**

Anthropic monitors security and checks for vulnerabilities on a regular basis, keeps its anti-malware protection current, and segments its networks. These practices help protect data belonging to Claude Free, Pro and Max users, and to accounts on those plans that use Claude Code. They are not the only measures in use. Anthropic classifies all three as system security measures, a group it lists separately from organizational security.